**Lower memory allocation for streaming on .NET Framework**

Applications that stream responses on .NET Framework with the Anthropic C# SDK got fewer allocations from the release of 2026-12-10, which also cut allocations during model deserialization. On the API side, that release gave the beta telemetry destinations resource a new entry under its delivery health information, named `delivery_health.traces`. All three changes shipped together as version 13.20.0.